**Weird one: my MCP client cancelled a task, got the acknowledgement, then polled and it still said `working`. A moment later it said `completed`. Is the server buggy?**

Both observations are allowed. In the MCP Tasks Extension (SEP-2663, created 2026-04-27), cancellation processing is eventually consistent, meaning the status you can observe may lag behind the acknowledgement. After a server acks `tasks/cancel`, the task MAY keep showing `working` or some other non-terminal status. It MAY also land in a terminal status other than `cancelled` if the work wrapped up before the cancellation could take effect, which would explain your `completed`. Write the client so that it treats the ack as receipt of the request and accepts whichever final status appears.